A labmate told me that one of the speakers in Anthropic's Claude Science webinar isn't an Anthropic employee at all, but a grad student in cancer research who won a hackathon. Did I hear that right?

You did. Faith Ogundimu is a PhD candidate doing cancer epigenomics research at RCSI, and she was one of the winners of a hackathon for Claude Science, Anthropic's AI workbench for scientific research. She is a featured speaker in the on-demand webinar "Claude Science AMA: How to accelerate scientific discovery," which presents her account of deploying agents into cancer research workflows and what she learned along the way. The other two featured speakers, Alexander Tarashansky and Araba Koomson, both work at Anthropic.